To reach the organization webhooks endpoints, a developer at a recipe-video site copied his everyday Claude Console admin commands and edited only the first one. He signed in under a new profile name, but his export line still reads the token from the `admin` profile.

The sign-in for organization webhooks uses its own `ant` CLI profile, such as `webhooks`, and that name belongs in both `ant auth login` and `ant auth print-credentials`:

```bash
ant profile list
unset ANTHROPIC_API_KEY
ant auth login --profile webhooks --scope "org:admin"
export ANTHROPIC_AUTH_TOKEN=$(ant auth print-credentials \
  --profile webhooks --access-token)
```

The `--scope "org:admin"` flag yields a token that isn't scoped to a workspace, which those endpoints accept. Because `org:admin` is the profile's only scope, it can't call Claude or run his usual commands. He notes the active profile from `ant profile list` and switches back afterward, for example with `ant profile activate default` if it was `default`.